Running totals, not increments, are what a Claude Messages API stream reports for tokens near its end. Because the counts are cumulative, code should not sum them from one event to the next. They sit in the `usage` field of an event that can appear once or several times and that signals top-level changes to the final `Message` object. That event is `message_delta`.